**Progress updates on Claude Platform**

Progress updates is a beta feature of Claude Platform that lets an application show the short notes Claude writes between tool calls while keeping Claude's reasoning hidden. Supported models are Claude Fable 5.2, Fable 5.1, Fable 5, Mythos 5.2, Mythos 5.1, Opus 5.6, Opus 5.5, Sonnet 5.6 and Sonnet 5.5, and they write the notes as `thinking` blocks. With `display: "updates"` and the `thinking-display-updates-2026-08-18` beta header, every `thinking` block that has text is an update. Claude Sonnet 5.5 offers the same with `type: "between_tools"` and no beta, and then there are no reasoning blocks.